The Zoom plugin is a partner-built plugin for Claude, kept under `partner-built/zoom-plugin` in Anthropic's knowledge-work-plugins GitHub repository. It helps plan, build and debug Zoom integrations. Among its skills is video-sdk, which contains a chat example guide at `skills/video-sdk/web/examples/chat.md`. That file describes itself as a "Complete guide to implementing chat functionality in the Zoom Video SDK for Web" and covers sending and receiving messages, chat history, chat privileges and file transfer.